Ramp Router supports linked billing, a feature that is in beta. It applies to customers whose Claude Platform organization is billed directly by Anthropic. Such a customer can link that organization in Ramp Router, and Anthropic then bills the customer for the Claude usage there. These terms appear in Ramp Router's Claude Marketplace listing.